**Q: Daily brief quickstart: are Slack and GitHub both reached over MCP?**

Only GitHub is. The Daily brief agent, a Claude Managed Agents quickstart in anthropics/claude-quickstarts, reads GitHub through the GitHub MCP server, authenticating with a read-only `static_bearer` token.

Slack works differently. The agent calls the Slack methods `conversations.history` and `chat.postMessage` directly with `curl`. It authenticates using `$SLACK_BOT_TOKEN`, a vault-substituted environment variable that is limited to slack.com.

The two paths share one vault, the Managed Agents resource that stores credentials. Both the Slack bot token and the GitHub token come from that same vault.